**I have a custom role in our Claude Enterprise org. I can see US-only inference, but I can't switch it. Is it broken?**

Check your role's Privacy permission first. A member with Privacy set to "Can view" is able to see the US-only inference setting, which keeps Claude's model processing in the United States, but isn't able to change it.

Three groups can change it on a usage-based Enterprise plan:

- Primary Owners
- Owners
- Members with a custom role whose Privacy permission is set to "Can manage"

If you already fall into one of those groups, the setting may be locked. That happens when your organization previously opted out of global routing or has US-only inference requirements in its contract.